A real-estate listing generator uploads files, lists models, and sends messages to Claude from a Google Cloud project. Wanting a history of those requests, the developer opened the audit settings, ticked a single logging checkbox, and now sees some calls recorded while others never show up.

For Claude Models on Google Cloud (Anthropic managed), a record of requests comes from the Data Access logs of Cloud Audit Logs, which are off by default. These logs come in several types, and different API routes write to different ones. A partial selection therefore gives a partial history.

The fix has three parts:

1. Open the audit log settings of the Google Cloud project.
2. Turn on Data Access logs for the service `claude.googleapis.com`.
3. Select every Data Access log type, not just one.